**One tool from an MCP server has a malformed `x-mcp-header`. Should my client fail the whole tool listing, or ignore the annotation and carry on?**

Neither. `x-mcp-header` marks a tool parameter for mirroring into an `Mcp-Param-{name}` HTTP header. Model Context Protocol (MCP) revision 2026-07-28 requires a Streamable HTTP client to reject any tool definition in which such a value violates the constraints, for example an empty value or an annotation on a `number` parameter.

Rejecting means excluding that one tool from the result of `tools/list`, so a single malformed definition doesn't stop the other valid tools from being used. Your client should also log a warning with the tool name and the reason for rejection. Clients on other transports, such as stdio, may ignore these annotations.